**Describing an image's location, type, size and background in MCP**

A Model Context Protocol (MCP) server describing an icon has to say where the image is, which it does with the mandatory `src` URI. It can add a light or dark background preference through `theme` (`light` or `dark`), list dimensions in `sizes`, and supply `mimeType` in case the server's type is absent or generic. In the 2026-07-28 specification these four fields make up an `Icon` object, and an array of such objects is the value of `icons`.